**The SSO steps say to add Claude under "Enterprise applications." We only have a Team plan. Does that mean we need to upgrade to Claude Enterprise?**

It doesn't. "Enterprise applications" is the name of a section in the Microsoft Entra admin center, and it is Microsoft's term for any app you integrate with Entra ID. The label has nothing to do with your Claude plan type. A Claude Team plan adds Claude under Enterprise applications exactly as an Enterprise plan or a Console organization does, and all three can use Entra ID single sign-on. The step that does depend on your plan is SCIM provisioning, which Team plans skip.